"Test System Prompt" is the plugin-dev agent-development skill's procedure for making sure that a Claude Code plugin agent's system prompt is complete. It begins by giving the agent a typical task. The tester then checks that the agent follows the process steps, verifies that the output format is correct, tests the edge cases mentioned in the prompt, and confirms that the quality standards are met.